Acknowledging every work item, sending heartbeats, downloading the agent's skills, and stopping the item when finished are among the jobs that SDK workers perform for self-hosted Claude Managed Agents sandboxes (beta). Those jobs become yours once you skip the SDK workers and the `ant` CLI and implement your own worker against the Environments Work endpoints.